`schema_data` is the Python list that the Claude Cookbook's Text to SQL guide (September 23, 2024) builds to index a SQLite schema for Retrieval Augmented Generation (RAG). It holds one item per column, each with a `text` string to embed and a `metadata` dictionary. The list goes to `load_data` on the guide's own `VectorDB` class, which embeds the texts with the VoyageAI `voyage-2` model.

```python
schema_data = [
    {
        "text": f"Table: {table[0]}, Column: {col[1]}, Type: {col[2]}",
        "metadata": {"table": table[0], "column": col[1], "type": col[2]},
    }
    for table in cursor.fetchall()
    for col in cursor.execute(f"PRAGMA table_info({table[0]})").fetchall()
]
vectordb.load_data(schema_data)
```